External sharing is a setting on Claude Team and Enterprise plans, found in Organization settings > Artifacts. It governs artifacts, the outputs such as designs, decks and docs that people create with Claude. By default, artifact links on these plans stay inside the organization. Sharing outside the organization with "anyone with the link" becomes available only after an Owner or Primary Owner turns on External sharing.